Halfway through a kitchen renovation, a carpenter has no stove, no sink and no wish to drive anywhere after a long day. He has a craving but hasn't settled on a restaurant, and he wants to see what is close by and have the food brought to him.

The Uber Eats plugin in the Claude marketplace is described for this kind of need. According to its listing, users can "Search and browse restaurants and dishes near you to find the meal you crave." He can therefore look by place or by dish. The listing also says that food is delivered to the user's doorstep from thousands of restaurants, both local and national ones.

He can add the plugin from claude.com/marketplace/plugins/uber-eats by selecting "Add to Claude".